Every failed Claude call in a plant-nursery's care-label printer is followed by a fixed five-second sleep and another try. The number five was a guess, and nobody knows whether it is too long or too short.

The built-in retries of the Anthropic TypeScript SDK already choose the pause. When the failed response has a `retry-after` header, the SDK waits as long as that header says before the next attempt. Otherwise it uses a short exponential backoff, meaning that the wait grows from one attempt to the next.

These waits apply to the errors that the SDK retries, such as 429 Too Many Requests, 5xx server errors and connection errors. The nursery can delete its sleep and state only how many retries it wants, where the default is 2:

```typescript
const client = new Anthropic({ maxRetries: 4 });
```